**Q: I'm new to keyless sign-in. The Claude Security action's setup asks for a "subject", an "owner ID" and a "repo ID". Where do I find those?**

Two GitHub CLI commands print them. Workload identity federation and the cloud providers all need these values for the Claude Security Plugin's GitHub Action: the repository's OIDC subject, written `<subject>`, and two numeric IDs, written `<owner-id>` and `<repo-id>`.

```bash
gh api repos/OWNER/REPO/actions/oidc/customization/sub --jq .sub_claim_prefix
gh api repos/OWNER/REPO --jq '.owner.id, .id'
```

Replace `OWNER` and `REPO` with your own names. The first command prints the subject. The second prints the owner's ID first and the repository's ID after it.